A wedding photographer attaches some receipts directly in Zoho Books and saves others to a folder, and she does not want to be asked for ones she has already filed. The month-end-prep skill in Anthropic's Small Business plugin sets an order: check the document, then the folder. Zoho Books invoices and expenses carry `has_attachment`, which says whether a file is attached. For documents above the attention threshold, Claude reads that field first. When it is `true`, the item is reported as "receipt on file (Zoho Books)". When it is `false`, Claude falls back to the folder scan, and after that to asking the owner. The photographer is asked only once both the document and the folder have been checked.